With Claude Code already running in one terminal tab, Ben, a data analyst, opens another tab and writes a new file of response instructions in `.claude/output-styles`. He returns to the first tab, and the running session hasn't noticed his file.

The file is a custom output style, Markdown instructions that set Claude's role, tone, and response format. In the terminal, Claude Code reads style files when it starts. A style created or edited during a running session needs a restart of Claude Code before the change is picked up.

After restarting, Ben can switch in either of two ways: run `/output-style <style>` with his style's name, or run `/config` and select it under **Output style**. The new style applies starting with his next message on v2.1.251 or later. Each later edit to the file calls for another restart.